**Q: First thing the ai-governance-legal setup asks? And what does the short version cover?**

Quick or full setup, before anything else. The cold-start-interview skill of the ai-governance-legal plugin, in Anthropic's claude-for-legal repository, tells Claude to open with a preamble of 3-4 short lines that puts this choice first.

The quick setup is billed at 2 minutes. It captures your role, your practice setting and which AI regulatory regimes apply to you, with the EU AI Act, NIST and state AI laws named as the regimes in question. You also get working defaults in three areas: use-case triage thresholds, the format for an AI impact assessment (AIA), and vendor AI positions. The alternative is the 15-minute full setup.